The general counsel of an online learning company opens an email claiming that one of its course videos infringes someone's copyright. She needs to tell the product team what the choices are.

Respond mode of the takedown skill, in the ip-legal plugin of Anthropic's anthropics/claude-for-legal repository, triages a DMCA takedown notice that someone sent you. She passes it the path to the notice, in this form:

```
/ip-legal:takedown --respond ~/Downloads/youtube-takedown-notice.pdf
```

The skill reads the incoming notice and assesses five things: license, fair use, defects, the host's §512(g) compliance, and the sender's credibility. It then presents four options, which are comply, counter, engage and ignore. It recommends a course and writes a triage memo. That memo is an internal document, so it keeps the work-product header, and like every output of the plugin it is a draft for attorney review.